**Setting up a Python project to call Claude on Foundry**

Getting a Python project ready for Foundry involves one install command and one import. The Foundry client ships inside the Anthropic Python SDK, so the package to add is the SDK itself, named `anthropic`, which pip fetches with `pip install anthropic`. In the code, the line `from anthropic import AnthropicFoundry` then brings in the client, ready to be constructed with a key and a Foundry resource name.

```python
# after running: pip install anthropic
from anthropic import AnthropicFoundry

client = AnthropicFoundry(api_key="...", resource="my-resource")
```